Four operations, four path templates and one tag: those are the coverage figures that the partner-built Zoom plugin for Claude, in the anthropics/knowledge-work-plugins repository, records in its reference file `cobrowse-sdk-api.md`. The one tag is named Sessions and holds all four operations. No method other than GET appears among them. The API that these figures describe is the Zoom Cobrowse SDK API.